**System requirements for computer use in the Claude Code CLI**

Computer use, the feature that lets Claude open apps and control the screen, has two platform requirements in the Claude Code CLI: the machine must run macOS 14 or later, and the session must be interactive. A separate version of computer use exists in the Desktop app, which supports both macOS and Windows. In the CLI, the feature is offered on Pro, Max, and Ultra plans, with a public beta for Team and Enterprise.